A crop-forecasting company keeps one long-lived secret in a config file. Both the job that updates Claude's permitted networks and a wall display that shows them use it.

Credentials for the Admin API's IP allowlist endpoints (beta, header `admin-ip-allowlist-2026-10-22`) call for tighter handling, and the steps depend on the organization type.

* **Any organization:** Put keys in a secrets manager and delete the ones no longer in use. That cleanup includes Console Admin API keys created before the team started using this API.
* **Claude Console:** If the automated job's platform has an identity provider, the job can use a short-lived token through WIF and store no key at all.
* **Claude Enterprise:** The wall display only reads, so its Enterprise Admin API key needs just `read:ip_allowlist`. The `write:ip_allowlist` scope, which also replaces the list, belongs with the updater.